**`context: fork` versus the `skills` field in Claude Code**

`context: fork` and the `skills` field are the two ways to combine skills and subagents in Claude Code.

| Approach | System prompt | Task | Also loads |
| :- | :- | :- | :- |
| Skill with `context: fork` | From agent type | SKILL.md content | CLAUDE.md, per the agent's startup context |
| Subagent with `skills` field | Subagent's markdown body | Claude's delegation message | Preloaded skills + CLAUDE.md, per the subagent's startup context |

The first puts the task in the skill, and the second uses skills as reference material.